Each month Rafael, a director of engineering, builds a slide showing how much his teams use Claude Code. The company is moving from Claude Console to Claude Enterprise, and he needs to know which numbers he can keep reporting.

Three usage analytics figures exist on both: lines of code written, acceptance rate and daily active users. Spend is shown differently. Console shows daily spend, while Claude Enterprise shows month-to-date spend per member in Organization settings under Usage, so that part of his slide changes. Contribution metrics, which describe work shipped with Claude Code, are also available on both. On Console they come via the Claude Code Analytics API, and Claude Enterprise shows PRs (pull requests) created and lines of code committed with Claude Code assistance.